**Choosing a relevance signal for a Claude Code plugin**

A plugin entry in `marketplace.json` can carry a `relevance` object whose nested `signals` object tells Claude Code when to suggest the plugin. Five fields are accepted: `cwd`, `cli`, `hosts`, `filesRead` and `manifestDeps`. At least one must be set, or Claude Code won't suggest the plugin. Pick the signal by asking what gives the work away.

**The work happens in a particular directory.** Use `cwd`, an array of glob patterns matched against the session's working directory. You get 10 patterns of 256 characters each.

**The work involves a command-line tool.** Use `cli`, an array of command names such as `["terraform"]`. Names are matched exactly against shell commands Claude has run this session. The limit is 10 entries of 64 characters each.

**The work contacts a known server.** Use `hosts`, which matches hostnames seen in `http://` or `https://` URLs in this session's Bash commands, for example `["registry.terraform.io"]`. The match is exact and case-insensitive. Write each entry as a bare lowercase hostname without scheme, port or path, up to 20 entries of 128 characters each.

**The work uses a file type.** Use `filesRead`, glob patterns such as `["**/*.tf"]` that are tested against paths of files Claude has read this session. Matching is forward-slash normalized and case-insensitive, with 10 patterns of 256 characters each.

**The project depends on a package.** Use `manifestDeps`, which matches dependencies declared in package manifests Claude has read this session. Each entry has the shape `{ "file": "...", "pattern": "..." }`, and both values are regular expressions. Ten entries are allowed, each value at most 256 characters, and manifests larger than 512 KB are skipped.